Noor, a paralegal, keeps a text file of carefully worded instructions. Whenever she needs Claude to pull filing dates off a court website, she finds the right paragraph, copies it, and pastes it into the browser chat.

Shortcuts in Claude in Chrome replace that file. A shortcut is a saved prompt that can be reused instantly:

1. Once a prompt works well, save it as a shortcut.
2. Type "/" in the chat to access saved shortcuts.
3. Select one to apply the same instructions.
4. Edit or delete shortcuts through the extension settings.

If Noor wants the filing-date check to happen without her starting it, she can also schedule the shortcut to automate it as a recurring task, using the clock icon in the upper right corner of the extension panel.